A vault secret gets no scrubbing when it shows up in an MCP tool result on a self-hosted Claude Managed Agents server. Even a simple echo of a secret stored in a vault stays in the result. The agent token, the short-lived JWT that names the agent, is handled differently: when an MCP server simply repeats it, the Managed Agents server swaps it for `[agent token removed]`.